**A halted Code session that resumes unattended**

A Code session may pick up its work again with no one at the computer. In Claude Desktop on 3P 20.10192.0 or later, this happens to local sessions and those on an SSH host after the token budget from `inferenceMaxTokensPerWindow` halted them: once a fresh window opens, the app messages Claude to carry on. The permission mode stays as it was, and consumption is charged to the fresh window. A wait longer than 24 hours rules out the restart. The checkbox tied to this behavior is **Auto-continue when limits reset**.